**Which Desktop version gets me the newer Code tab layout on a third-party provider?**

*We use Claude Desktop through a third-party provider, and new sessions still show the environment above the prompt box.*

That is the earlier layout, and updating Claude Desktop moves the environment under the prompt box. With a third-party provider, the version you need depends on where your sessions run:

* **On your own computer:** v3.1623.0 or later.
* **On your organization's infrastructure:** v4.29.0 or later, which you get from your administrator.

If you aren't sure which case applies to you, ask your administrator where your sessions run. The earlier layout doesn't include the session details panel or saved local and SSH environments.